Nadia, a backend developer, published a latency chart from her own Claude Code session and dropped the link into her team's Slack channel. A teammate left a comment on it mentioning `@claude` and asked for a different time range, and nothing happened.

That outcome matches how Claude Tag works. Page comments reach Claude on pages that Claude published from a Slack channel or from a thread in a channel. Two cases fall outside this: a page that Claude published in a direct message, and an artifact (a generated document, page, chart or file) that a user published from their own Claude Code session and linked in Slack.

In both cases, changes are requested in the conversation where the page was made. Nadia therefore asks for the new time range in her Claude Code session.